A program that manages a Claude Enterprise organization through APIs needs a credential for that kind of organization, the one used for Claude apps such as claude.ai. That credential is an Enterprise Admin API key. Which APIs the program can work through depends on the key's scopes, so they need to cover the APIs that the program calls.